Quotation marks surround every sourced phrase in a book club discussion generator, and members complain that some of these "quotes" are not word for word what the author's essay says. The developer had wrapped Claude's own phrasing in the marks.

A Claude API response with citations enabled holds two kinds of text. The `text` field of a cited block is the answer's wording of a claim. The `cited_text` field in its citation is the passage extracted from the document. They need not match:

```json
{
  "type": "text",
  "text": "important findings",
  "citations": [
    {
      "type": "content_block_location",
      "cited_text": "These are important findings.",
      "document_index": 2,
      "document_title": "Custom Content Document",
      "start_block_index": 0,
      "end_block_index": 1
    }
  ]
}
```

The generator should show `text` as ordinary prose and reserve quotation marks for `cited_text`, which the API extracts directly and which does not count toward output tokens.